When an admin authorizes a Claude connector for a whole Team or Enterprise organization, something has to tell the connector who each member is. That role can go to the organization's identity provider, an option labeled IdP-managed, or to Claude directly, a beta option labeled Claude-issued. Enterprise-managed auth calls this choice the identity source, and every connector is assigned one of the two.